# Feature flags and Claude Code Remote Control

Remote Control connects claude.ai/code and the Claude mobile app to a Claude Code session on your computer. Claude Code learns whether the feature is enabled for your account by consulting a feature-flag service. That check can fail in two ways, and each has its own error.

In the first, the service is unreachable, typically because there is no network or a proxy stops the request. Claude Code then says "Couldn't verify Remote Control eligibility". Retrying once you are online is the remedy, and `claude doctor` gives details.

In the second, an environment variable has switched off feature-flag evaluation. The error is "Remote Control requires feature-flag evaluation", and its full text identifies the variable. Versions before 2.1.154 described this configuration as "Remote Control is not yet enabled for your account".

The variables fall into two groups. `CLAUDE_CODE_DISABLE_NONESSENTIAL_TRAFFIC`, `CLAUDE_CODE_DISABLE_FEATURE_FLAGS`, and `DISABLE_GROWTHBOOK` have a single fix: unset the named one in your shell environment or in the `env` block of a `settings.json` file, wherever it was defined.

`DISABLE_TELEMETRY` and `DO_NOT_TRACK` are more forgiving. A Pro, Max, Ultra, Team, or Enterprise user keeps Remote Control with them set, as long as neither `CLAUDE_CODE_DISABLE_FEATURE_FLAGS` nor `DISABLE_GROWTHBOOK` is set. Two cases break that rule. If your organization requires Trusted Devices, you must unset the variable wherever it's set before Remote Control works. If you run v2.1.154 through v2.1.282, either variable raises the feature-flag error, and the answer is to update Claude Code to a version that supports Remote Control with these variables set.